**We've been integrating Zoom video into our Android app for a while, and I'm reviewing the join code in the Zoom Claude plugin. How does it handle a failed initialization or a failed join?**

It checks each result before moving on. The Android session join example in the Zoom plugin's Video SDK skill (partner-built, in anthropics/knowledge-work-plugins) uses Kotlin's `check` function, which stops execution with the given message when its condition is false. There are two such checks. The first follows SDK initialization:

```kotlin
val initResult = videoSdk.initialize(initParams)
check(initResult.isSuccess) { "SDK init failed" }
```

The second follows the call to `videoSdk.joinSession(...)`, whose return value is stored in `joinResult`:

```kotlin
check(joinResult.isSuccess) { "Join failed" }
```

A failed initialization therefore never reaches the listener or join steps, and a failed join never reaches the calls that start video and audio.